A sales trainer at a software reseller is preparing a one-page handout for new hires. She wants it to show exactly which tools come with the sales plugin that her team plans to add to Claude, with every name spelled correctly.

That plugin is Highspot by Seismic, and its Claude marketplace listing names seven tools:

- `search_content`
- `get_content_answer`
- `get_deal_answer`
- `lookup_deal`
- `get_content_recommendations`
- `get_item_content`
- `generate_pitch`

For the handout, she can group them by the words in their names. Four contain "content": `search_content`, `get_content_answer`, `get_content_recommendations` and `get_item_content`. Two contain "deal": `get_deal_answer` and `lookup_deal`. The remaining one is `generate_pitch`. This grouping is her own way of arranging the page; the listing at claude.com/marketplace/plugins/highspot presents all seven together under the heading "Tools."